**Q: I'm new to this and want to give the agent in the Linear × Claude Managed Agents quickstart access to a repo. How careful do I need to be, and can I restrict its network access?**

Be as careful as you would be running a script a stranger wrote, which is the comparison the quickstart's `skill.md` makes. The agent has the full toolset (`bash`, web fetch) with `always_allow`, runs in a sandbox with unrestricted egress, and nobody approves a step, while its prompt comes from issue text that anyone with access to the Linear workspace can write. Keep secrets out of the sandbox. If you mount a repo or add MCP tools, scope their credentials to what a hostile issue should be able to touch. To restrict the network, switch networking to `limited` with an allowlist in `environments/linear-assistant.yaml`.